**Users of my Zoom App pick their theme and language before a call starts. What's a clean way to get those choices into the meeting?**

The Zoom plugin in Anthropic's knowledge-work-plugins repository has a "Pre-Meeting Settings" pattern for this. Settings are configured in the app's main client instance and used by its meeting instance. Once both have called `connect()`, the meeting instance asks for them from its `onConnect` listener:

```javascript
zoomSdk.addEventListener('onConnect', async () => {
  await zoomSdk.postMessage({
    payload: JSON.stringify({ type: 'request-settings' })
  });
});
```

The main client instance's `onMessage` listener sees `request-settings` and answers with `JSON.stringify({ type: 'settings', data: settings })` as its payload. When the meeting instance's own `onMessage` listener gets a `settings` message, it stores `msg.data` and passes it to `applySettings`.